**Does `"reason": "failed"` on the label result in Inference hooks mean the user's document is corrupt?**

It doesn't say that. A damaged file has its own reason, `damaged`, under type `unreadable`. The `failed` reason comes under `sensitivity_labels.type` `not_checked` in a file frame, the request sent to your AI security server for a checked upload (file checks are in beta, Claude Enterprise only).

The named `not_checked` reasons are:

- `failed`: the Microsoft Purview label read failed, Anthropic skipped it, or Anthropic couldn't rely on the answer.
- `time_limit`: the read ran out of time. Anthropic waits 1 second for labels.
- `not_supported`: the upload route doesn't read labels.

The reason is `null` when none of these fits.